`ant profile activate <profile>` activates a CLI profile. For a platform offering Enterprise Frontier Safeguards (EFS) on Claude Platform, it is the middle step in pointing CLI sign-in at the workspace that Messages API requests should go through. First sign in under a CLI profile for that workspace, then activate the profile, and finally confirm the result with `ant auth status`.

```bash
ant profile activate <profile>
ant auth status
```